**How many calls must my code make to take a Managed Agents task from start to finish? One per stage?**

No, one user event sets off every stage. In Claude Managed Agents (beta), once a session exists, your application sends a message to it, as in this Python SDK call:

```python
client.beta.sessions.events.send(
    session.id,
    events=[
        {
            "type": "user.message",
            "content": [{"type": "text", "text": "Write a script that prints the first 10 primes"}],
        },
    ],
)
```

The service then provisions a sandbox according to the environment configuration, runs the agent loop in which Claude picks tools, executes those tool calls, and streams events to you. The sequence ends when the agent has nothing left to do and emits `session.status_idle`. Open the event stream before sending the message, then process events as they arrive.